A solar-installer proposal writer keeps each customer's renewal credential in a read-only configuration file. The first renewal works, and the next one, an hour later, fails.

Refresh tokens in Claude Platform OAuth (beta) work once. For a `billing:attribution` connection, the link that bills the customer's Claude organization, every refresh returns a new `refresh_token` that replaces the one sent, so it needs writable storage. The request carries client authentication and must not include `scope`:

```bash
curl -X POST https://auth.claude.com/v1/oauth/token \
  -H "Content-Type: application/x-www-form-urlencoded" \
  --data-urlencode "grant_type=refresh_token" \
  --data-urlencode "refresh_token=$CURRENT_REFRESH_TOKEN" \
  --data-urlencode "client_id=$CLIENT_ID" \
  --data-urlencode "client_assertion_type=urn:ietf:params:oauth:client-assertion-type:jwt-bearer" \
  --data-urlencode "client_assertion=$ASSERTION"
```

Save the returned token before the next renewal. Resending a replaced refresh token more than 30 seconds later revokes all of the connection's tokens, the current access token included.